On the last day before submission, a QA engineer has a list of links and screenshots already ticked off and asks which parts of the Zoom app's behavior still need a check. The Zoom plugin's Marketplace Publishing & ISV Guide puts three functional items on its pre-submission checklist for Zoom App Marketplace review. First, the deauthorization webhook handles cleanup; this is the handler for the `app_deauthorized` event, which arrives when a customer uninstalls the app. Second, the OAuth flow, through which a customer authorizes the app, completes successfully. Third, error handling is user-friendly. Each item has a counterpart in the guide's list of common rejection reasons: missing deauthorization handling, a broken OAuth flow and poor error messages.